A quality technician has a batch of brackets in which some passed, some were scrapped, and some were fixed and then passed. She wants to know how the fixed ones affect the share of good output. The OEE reference in the Claude for Manufacturing daily-production-report skill defines the quality component this way:

```
Quality = good count / total count
```

Total count is good plus scrap plus rework, per the plant's own convention. The reference singles out rework as the ambiguous category. A part reworked into conformance was not made right the first time, so first-pass yield leaves it out of the good count. Under first-pass yield, her repaired brackets appear in the total but not among the good parts.